**`estimated_tokens` on `thinking_delta` events**

`estimated_tokens` is a number-or-null field on `thinking_delta` stream events in the beta Claude Messages API. It estimates how many thinking tokens were generated since the previous count in the same response, and the sum of its values across the response serves as a progress indicator. The field is present whenever the `thinking-token-count-2026-05-13` beta is set. Its value is `null` unless thinking text is being withheld, for example when `thinking.display` is `"omitted"`, and a count is due.